A literature-review tool has a "top up and continue" button. It restarts jobs that ran out of funds, but a job the researcher had halted by hand sometimes stays frozen.

The tool uses dynamic workflows in Claude Managed Agents (beta), where a workflow run is a job spread over threads. Raising or removing the session's budget resumes the runs that the budget paused. Each of them gets a `workflow_run.status_running`, including a run with no thread at work, and the session goes back to `running` unless a call is waiting on your client.

A run paused by your `user.interrupt` is a different case, and the budget change can't be relied on to resume it. For that run, send a `user.message` asking the agent to resume. If the session is `idle` with `budget_reached`, change the budget first, since the message returns 400 until then.